`client.messages.create` is called once per turn by the agent loop in the Claude Cookbook multi-agent latency notebook, using the async Python SDK. Besides the model, system prompt, tools and history, the request sets `max_tokens=16000`, an effort level through `output_config`, and a top-level `cache_control` that turns on automatic prompt caching. A `metadata` object carrying `user_id` is included only when `USER_ID` is set.

```python
resp = await client.messages.create(
    model=MODEL,
    max_tokens=16000,
    system=system,
    tools=tools,
    messages=messages,
    cache_control={"type": "ephemeral"},  # automatic prompt caching
    output_config={"effort": EFFORT},
    **({"metadata": {"user_id": USER_ID}} if USER_ID else {}),
)
```